A junior analyst covering a long-established packaging manufacturer has a peer table full of ratios and needs to decide which one should drive the valuation. Anthropic's anthropics/financial-services GitHub repository addresses this in the Task 3 (Valuation Analysis) reference of the equity-research plugin's initiating-coverage skill.

The peer table carries five multiples: EV/Revenue and EV/EBITDA, each on a last-twelve-months (LTM) and next-twelve-months (NTM) basis, plus NTM P/E. EV stands for enterprise value. Before applying peer multiples to the target company, the workflow tells Claude to pick one primary multiple, and for mature companies that is typically EV/EBITDA.

The workflow's quality checklist tests the same choice, asking whether the selection is appropriate: EV/EBITDA for mature businesses and EV/Revenue for high-growth ones. A mature manufacturer therefore points to EV/EBITDA as the usual pick.